`x-should-retry` set to `false` on a Compliance API 500 marks the failure as deterministic: each retry would fail in the same way.

```http
HTTP/1.1 500 Internal Server Error
x-should-retry: false
```

The Anthropic SDK honors the header automatically. A generic HTTP retry library that retries on every 5xx status needs to be configured to suppress retries whenever the header has the value `false`.